**My app attaches client codes to Zoom Phone calls. Since the endpoints are named "Add a client code", I was going to ask for a `phone:write` scope. Correct?**

Not according to the granular scopes reference in the Zoom plugin, the partner-built plugin in anthropics/knowledge-work-plugins. Despite the word "Add", both endpoints use an update scope. Add a client code to a call history and Add a client code to a call log are each mapped to:

- `phone:update:call_log:admin`
- `phone:update:call_log:master`

The same pair of OAuth scopes serves both endpoints. Neither one lists a write scope, and neither lists an unsuffixed `phone:update:call_log`.